**Q: I'm new to VPC Service Controls. If I let Claude Tag through to Cloud Storage, does it get access to everything in there? Can I tighten it?**

The ingress rule for calling a Google API, such as `storage.googleapis.com`, lets the identity behind your Claude Tag Google Cloud identity connection call that API in the project holding the resource. That identity is the service account, or the federated identity if the connection names none. What it can actually read or change is still set by its IAM roles. For a tighter rule, restrict it to specific methods, which works only where Google supports method restrictions. Keep in mind that the rule accepts the identity from any network, so stolen credentials would pass the perimeter.